**Q: I saw a Clio plugin in the Claude marketplace. What does it actually do?**

The Clio plugin brings the legal intelligence of Vincent, Clio's legal AI agent, into Claude. With it, a user can research the law, analyze dockets and develop case strategy. It draws on two Clio resources, Clio Library and Clio Docket, and provides citations back to the underlying sources. Clio Library is where the plugin searches case law, legislation and commentary, and the docket analysis covers filings in US federal and state cases. The plugin requires Clio Work, and the features and jurisdictions available depend on the user's plan.